**Authorize SSO** is a button that appears in place of **Link** on Claude's **Organization settings > Git providers** page, where GitHub is linked for Claude Tag. It means your GitHub token isn't authorized for that GitHub organization's single sign-on (SSO). Clicking it opens github.com so you can authorize the token. You link the organization afterward, once you have returned to the Git providers page.